A team lead planning her week needs to know when she must be present during a language migration and whether translation could begin without her. The gap inventory step in Anthropic's Claude Code Migration Kit ends at a stop. Claude shows the human the counts, the UNKNOWN rows (entries still contested after review) and the conflict list from the joint audit of inventory and rulebook. The prompt states, "No implementer starts until I sign off." The report closes with an estimated duration for the next step, the stress test, given in both wall-clock minutes and active-attention minutes and derived from the row counts just produced. She can use the two figures to see how long the stress test should run and how much of it needs her attention.